**New to this: my remote MCP server's event webhooks never show up in the MCP Inspector on my laptop. What am I missing?**

Probably an address that the server can reach. The MCP Inspector receives Events webhooks on a `POST /webhooks/events` route on the web UI listener. Its default address is `http://<bind host>:<CLIENT_PORT>/webhooks/events`, and a remote server usually has no way to get there.

Run a tunnel or reverse proxy yourself and give its public base URL to the web backend in `MCP_WEBHOOK_PUBLIC_ADDRESS`:

```bash
MCP_WEBHOOK_PUBLIC_ADDRESS=https://tunnel.example.com mcp-inspector --web
```

The Inspector appends `/webhooks/events` unless your value already ends in it, so this example becomes `https://tunnel.example.com/webhooks/events`. Use an absolute `http` or `https` URL with no credentials, query string or fragment, or the value is ignored with a warning.